**How to install the Data Analyst plugin and connect it to data**

The Data Analyst plugin (`data`) from anthropics/knowledge-work-plugins handles SQL queries, data exploration, visualization, dashboards and insight generation. It was designed mainly for Cowork, Anthropic's agentic desktop application, and it works in Claude Code as well. Its README says that any data warehouse, SQL dialect or analytics stack will work.

**Step 1: Install it.** Run two commands in this order. The first adds the marketplace, and the second installs the plugin from it.

```
claude plugin marketplace add anthropics/knowledge-work-plugins
claude plugin install data@knowledge-work-plugins
```

**Step 2: Connect a data warehouse.** The plugin works best when it is connected to data infrastructure through MCP servers, which are the connections that enable direct data access. Configure them in `.mcp.json` or in Claude Code settings. For the best experience, the README recommends a data warehouse MCP server, for example Snowflake, Databricks, BigQuery or any SQL-compatible database. With that connection in place, the README says Claude will query the warehouse directly, explore schemas and table metadata, run analyses end-to-end without copy-pasting, and iterate on queries based on results.

**Step 3: Add servers for the rest of the stack.** The README suggests six categories:

| Category | Suggested tools |
|---|---|
| Data warehouse | Snowflake, Databricks, BigQuery, Definite, or any SQL-compatible database |
| Analytics/BI | Amplitude, Looker, Tableau, or similar |
| Notebooks | Jupyter, Hex, or similar |
| Spreadsheets | Google Sheets, Excel |
| Data orchestration | Airflow, dbt, Dagster, Prefect |
| Data ingestion | Fivetran, Airbyte, Stitch |